The system card and the announcement are two separate anthropic.com resources for Claude Sonnet 5.6. The system card, at https://www.anthropic.com/document/claude-opus-5-6-sonnet-5-6-system-card, holds the model's safety evaluations and deployment decisions. The announcement, at https://www.anthropic.com/claude-opus-5-6-and-sonnet-5-6, is the launch post for the model, which was released on December 21, 2026. Both addresses include Opus 5.6 as well as Sonnet 5.6 in their paths, and both are the links that Anthropic gives for Claude Sonnet 5.6.